**Why the LlamaIndex image program is called with empty parentheses**

Nothing is passed at run time in the structured-output example of the Claude Cookbook LlamaIndex multi-modal notebook (March 8, 2024): the Python line is just `response = llm_program()`. The picture to read and the instructions for the `AnthropicMultiModal` LLM were already attached when the program was built. They entered through two keyword arguments of `MultiModalLLMCompletionProgram.from_defaults`, namely `image_documents` for the images and `prompt_template_str` for the prompt.

```python
llm_program = MultiModalLLMCompletionProgram.from_defaults(
    output_cls=TickerList,
    image_documents=image_documents,          # supplied at creation
    prompt_template_str=prompt_template_str,  # supplied at creation
    multi_modal_llm=anthropic_mm_llm,
    verbose=True,
)
response = llm_program()  # no arguments
```